**The pricing-promotions skill in Claude Commerce Agents**

Anthropic's `anthropics/commerce-agents` repository defines two agents built on Claude: a shopping agent for customers and a merchant agent that a business's staff use to run the back office. The merchant agent's pricing work is governed by a skill kept at `merchant-agent/skills/pricing-promotions/SKILL.md`. It applies to five kinds of work: price changes within the store's guardrails; rate recommendations drawn from demand or sell-through pace; promotions with a scope, a depth and dates; markdowns for stock or capacity that is not selling; and the margin preview before staging. Two neighboring tasks fall outside it. The skill is not needed for explaining why revenue moved, or for writing promotional copy.

The skill's central idea is the price proposal, which has three parts: a few figures the tools returned, one staged change, and that change's preview. In this repository every merchant write is staged until a person approves it, and the operator decides from the preview.

The figures start with one tool. Claude is told to read `get_pricing_context` for each listing before anything else. The result holds the current price, the cost and `margin_pct`, the allowed range, two caps on how far a price may move, and `demand_signal`.

Margins are to be quoted, never calculated by Claude. The skill assigns each margin figure an origin: `margin_pct` is read from pricing context, while `margin_before_pct`, `margin_after_pct` and `margin_impact` are read from the staged change record. Because those three belong to the record, the note attached to a staged change carries no margin claim.